Noor's agent needs to read from a project tracker that requires signing in. Eventually her customers, who run small design studios, will use the agent from inside her app.

For inputs behind logins, the launch-your-agent skill uses Claude Managed Agents MCP servers together with vaults, which hold the credentials. The servers are listed in `mcp_servers[]`, and the vault setup goes in `LAUNCH.md`. At launch, a vault is created with `POST /v1/vaults`, credentials are added through `/credentials`, and the resulting `vault_ids` are passed when the session or deployment is created.

Noor's second need changes the pattern. When an agent is used through the founder's own product, rather than from a terminal or an internal dashboard, the skill points to a vault-per-user pattern. On the skill's overview page, this setup appears on the Connectors & vaults card.